**`find_available_rooms` and `book_room` in the room booking example**

`find_available_rooms` and `book_room` are the only two tools on the fictional room booking MCP server in Claude Academy's course on building an MCP server. `find_available_rooms` calls two API endpoints: `GET /rooms`, which lists rooms, and `GET /bookings?day=`, which lists a day's bookings. `book_room` calls `POST /bookings`, which adds a booking. The API has a fourth endpoint, `DELETE /bookings/{id}`, for cancelling a booking. No tool uses it, since cancelling is part of neither finding a room nor booking one.